Some applications rebuild conversation history by keeping only visible text and tool calls. That approach leaves out something the Claude API calls for when thinking is combined with tool use. The reasoning Claude produced alongside its tool request, known as the thinking block, goes back in the same request that posts the tool's output. It must be whole and unedited, signature included, and all other blocks from the earlier turn travel with it. This holds for the request carrying the `tool_result` even on models such as Claude Haiku 4.5 that strip previous thinking blocks later on.